**Claude Fable 5.2 came out in November 2026, so it should know about events up to roughly then, yes?**

Release date and knowledge cutoff are separate things. Claude Fable 5.2 was released on November 9, 2026, but its reliable knowledge cutoff, the date through which its knowledge is most extensive and reliable, is June 2026. Its training data cutoff is June 2026 as well.

Two less expensive models reach later. Claude Opus 5.6 ($4 input / $20 output per million tokens) and Claude Sonnet 5.6 ($2 / $10) both have a reliable knowledge cutoff of October 2026, four months past that of Claude Fable 5.2 ($8 / $40). A higher price in this lineup doesn't signal more recent knowledge.